The caching factor Anthropic reports for Claude Managed Agents is 1.7, a ratio of two prices for identical requests. It is not an on-versus-off comparison, because Managed Agents applies prompt caching itself. Using token counts recorded in Claude Haiku 5.5's October 7, 2026 run, the numerator bills every input token at the input price with output tokens unchanged. The denominator prices each session by itself, treating a request's prior prompt as a cache read and its new tokens as a 5-minute cache write. The 87 requests over 100,000 tokens pay the higher long-prompt prices on both sides.